Marco automates offboarding for a game studio's build bots. He has an Admin API key on hand and plans to use it in a new step that takes a bot out of a workspace.

That key will not work. The Claude API's Delete Service Account Workspace Member endpoint, `DELETE /v1/organizations/workspaces/{workspace_id}/service_accounts/{service_account_id}`, does not accept Admin API keys. It requires an OAuth access token with the `org:admin` scope, and there are two ways to get one. The first is to log in with that scope:

```bash
ant auth login --scope org:admin
```

The second is a workload identity federation (WIF) rule. Whichever route Marco picks, the resulting OAuth token goes into the request's `Authorization: Bearer` header, and his Admin API key stays out of this call.